**A falling row that does not mean fewer skills are used**

Suppose an organization turns on Chat and Cowork unified, which puts Cowork's features inside claude.ai chat, and members shift their work to chat or cloud sessions. One row in the plugin usage report may shrink afterward even though members use skills as much as before. Skill use in chat or cloud sessions almost never counts toward that row, which tracks skills the Claude desktop app adds to some sessions. The row in question is `anthropic-skills` in the beta Claude API endpoint `GET /v1/organizations/analytics/plugins`.